`StreamStreaming`, called through `WithRawResponse` in the C# SDK, gives a Claude Managed Agents event stream (beta) that may stop while the turn is still in progress. It can simply end, or it can throw; a stall raises `TaskCanceledException`. A flag set only by status events tells an early end from a finished turn. Recovery means reconnecting, without sending the user message again.

```csharp
using var stream = await client.Beta.Sessions.Events.WithRawResponse.StreamStreaming(session.ID);
bool done = false;
await foreach (var e in stream.Enumerate())
{
    if (e.Value is BetaManagedAgentsSessionStatusIdleEvent idle)
        done = idle.StopReason.Value is not BetaManagedAgentsSessionRequiresAction;
    else if (e.Value is BetaManagedAgentsSessionStatusTerminatedEvent)
        done = true;
    if (done) break;
}
if (!done) throw new IOException("The stream ended before the turn did; reconnect.");
```